To detect pregnancy during a trial, women of childbearing potential (WOCBP) have serum β-hCG measured at screening and urine tests at subsequent visits, backed by self-report. The sponsor must be informed within 24 hours of awareness, whether the pregnant person is a participant or the partner of a male participant, on a form giving estimated conception date, estimated due date and test result. These requirements make up part of subsection 8.3.9 in Anthropic's clinical-trial-protocol skill.